**Clearing or editing one field of a Claude Tag Bundle**

To erase a Claude Tag Bundle's `description` or `instructions`, a caller sends that field as null or as an empty string. Omitting the field does not erase it, because fields missing from the request keep their current values. The same rule lets a caller rename a Bundle without resending its description and instructions. These edits go through Update Bundle in the beta organization API:

```
POST /v1/organizations/claude_tag/bundles/{bundle_id}
```